Every request to adjust Claude in #warehouse lands on Dimitri, the Owner of his company's Claude organization, and he would like the shift supervisor to handle them.

On the Enterprise plan, Claude Tag lets him name her a channel manager, someone who sets up Claude in that channel without the Owner role. He goes to **Claude's access > Channels** (`claude.ai/admin-settings/claude-tag?access=channels`) and opens the page for #warehouse. In the header he selects **Add managers**, searches for people or groups, and selects each one to add. Last, he checks each manager's access level, since the role works only on **Custom roles**.

The channel must be a public or private channel. If it isn't listed, Claude has to be added to it in Slack first. A Claude Tag admin whose role sets **Identity & Access** to **Can manage** can add managers too.